Royalty statements at an independent record label are assembled by an agent whose tools now run on the label's own host. Creating a session suddenly returns a 400 with this text:

```text
Environment env_... is a self-hosted environment. `resources` are not supported with self-hosted environments.
```

The developer reads it literally and is about to strip out everything attached to the session, including the memory store.

The wording is broader than the actual rule. In Claude Managed Agents (beta), this error means the session includes a `file` or `github_repository` resource, neither of which a self-hosted environment supports. The message talks about `resources` as a whole and never identifies which type triggered it. `memory_store` resources are still permitted, so the memory store can remain. The fix is to remove any `file` or `github_repository` entries and, if the agent needs input files, stage them for the session.